Yusuf is building a mobile game and keeps several chats in one classic Claude project. On Monday he pasted his save-file format into one chat, and on Tuesday he pasted it again into another. He wants it available everywhere without repeating himself.

Context is not shared across chats within a project unless the information is added to the project knowledge base. That knowledge base sits on the right side of the project's main page, and whatever is uploaded there is used in all chats within the project.

Yusuf clicks the "+" button in the knowledge base and uploads the format description. It accepts documents, text files and code snippets, so his parser code can go in as well. Claude processes the material and uses it as context in the project's chats.